**Q: We keep everything in Notion, and my partner prefers Canva. Can the payroll run sheet go to either of those?**

Yes. The payroll-prep skill in Anthropic's small-business plugin supports output preferences of docx, md, notion and canva, and delivers the same run sheet content in the chosen form. The docx and md preferences produce a DOCX or markdown file. A notion preference produces a Notion page created via the connector, in a named destination and never overwriting. A canva preference produces a Canva Doc via the Canva connector: a new design each run, named with the date, with tables turned into lists. If Notion or Canva is not connected, Claude falls back to the default visual artifact, an HTML run sheet, and says that the missing connection is the reason.